Partner-operated Claude platforms, meaning Amazon Bedrock and Claude Models on Google Cloud (Google managed), apply request size limits of their own instead of the first-party Claude API's limits. Bedrock caps a request at 20 MB. Claude Models on Google Cloud (Google managed) caps it at 30 MB. Before relying on either number, consult that platform's own documentation, which holds the current values.